**154 tasks, eight tools, 33 configurations**

Running 154 insurance desk-agent tasks under 33 configurations of Claude Opus 5.5, Claude Sonnet 5.5 and Claude Haiku 5.5 produces a recorded sweep that shows the effect of each way of reducing latency. The tasks are letters, quotes and pre-screens, all handled with eight simulated tools. Rerunnable live demos accompany the sweep, though results may not replicate because latency varies with service conditions. This setup belongs to the Claude Cookbook notebook of November 2, 2026 titled "Latency Optimization on the Claude API".